**Memory store `description`**

`description` is an optional field of a Claude API memory store, the container for agent memories created with the beta endpoint `POST /v1/memory_stores`. It holds free text, at most 1,024 characters, that says what the store contains. When the store is attached to a session, this text is included in the agent's system prompt, so write it with the agent as the reader. If no description was set, responses return an empty string in the field.